**How do I turn the Sign in with Claude code into an ID token?**

*I have the `code`. Which SDK method do I call?*

No SDK covers `auth.claude.com`, so your back end POSTs JSON to the token endpoint itself, which keeps the ID token out of the browser. This Python example for the beta uses `httpx`. Here `code` comes from the callback, and `stored` holds the PKCE code verifier you saved when the sign-in began:

```python
import os
from pathlib import Path
import httpx

response = httpx.post(
    "https://auth.claude.com/v1/oauth/token",
    json={
        "grant_type": "authorization_code",
        "code": code,
        "code_verifier": stored["code_verifier"],
        "redirect_uri": "https://app.example.com/claude/callback",
        "client_id": "clid_01ABcDeFgHiJkLmNoPqRsTuV",
        "client_assertion_type": "urn:ietf:params:oauth:client-assertion-type:jwt-bearer",
        "client_assertion": Path(os.environ["CLIENT_ASSERTION_FILE"]).read_text().strip(),
    },
)
response.raise_for_status()
```

The client assertion is a short-lived JWT issued by your identity provider. Public clients omit both assertion fields, and an app with a client secret sends `client_secret` in their place.